**What follows the "Join" click in Claude Console**

Clicking "Join" is not the last step when an admin of a prepaid billing account opts in to sharing Claude Code sessions with Anthropic. Claude Console then asks the admin, who needs the organization's authorization to enter into agreements, to accept a set of terms. These are Anthropic's Service Specific Terms for the Development Partner Program. Participation can be disabled anytime afterward, though previously shared data is retained for up to two years.